**Worked Example: Merging a Week in marketing-monday**

The marketing-monday skill in Anthropic's Small Business plugin merges growth data, customer feedback, and a competitor scan into one weekly page. Consider a hypothetical week with strong lead volume, a falling win rate, and reviews complaining about response time.

**What arrives from the growth step.** The `growth-pulse` skill produces a five-view dashboard, but marketing-monday carries forward only the single sentence that explains the period, the biggest drop-off in the funnel, and any product carrying the whole trend.

**Finding the link.** Claude is told to read the inputs together and find where they explain each other. This week matches a pattern the skill names: falling win rate with strong lead volume, plus review complaints about response time, is one story told twice. The other named patterns are sentiment sliding while revenue holds (an early warning that shows up in revenue two months out), a competitor's price move against a thin-margin product (a decision, not a note), and a quiet-customer list growing alongside a new competitor location (churn with a named cause).

**Filling the five parts.** The *Headline* states the response-time story in a sentence. *How growth performed* gives the numbers, each with its comparison. *What customers said* presents themes with verbatim quotes. *What changed around you* lists observed, dated competitor moves. *Do these three things this week* closes the page.

**Writing the actions.** The skill calls for exactly three, ranked by size of impact rather than ease. Each states what to do, the number from the brief that justifies it, and roughly what it is worth. In a week when nothing needs to change, the brief says that instead.